A real estate agent has recurring tasks scheduled in Claude and is pausing her paid subscription during a slow stretch. She wants to know whether those tasks will keep running and whether she'll have to start over when business picks up. She uses Claude Duet, which can't be opened after a paid plan ends. Her scheduled tasks are put on hold at that point. Her Claude Duet data is kept, so it's there if she resubscribes. A user who doesn't want Anthropic to keep that data should delete their Claude Duet data before the plan ends. Since the agent expects to return, she can leave hers in place and cancel at least 24 hours before her next billing date to avoid another charge.